Tomás, a student building a Python data-cleaning script, watches Claude Code edit a file in his terminal. A single line appears under the edit saying new issues were found, with a count but no details. He wants to learn from the errors and scrolls around looking for them.

That line comes from his `pyright-lsp` code intelligence plugin, which connects Claude Code to a Python language server that reports errors and warnings. After Claude edits a file the server handles, the conversation displays just a summary in this form:

```
Found N new diagnostic issues in M files (ctrl+o to expand)
```

The individual issues aren't printed by default. To read them, Tomás presses **Ctrl+O**. Claude has already received the errors and warnings from the server, so the keystroke is only for his own reading.